Contacting a crisis helpline found through Claude takes no special preparation. There is no script, and an opening like "I'm not sure where to start" works fine. A person can stay anonymous, because giving a name or any identifying details is not required. Being in crisis is not a condition either: many people reach out to helplines when they are stressed, lonely, or just having a hard day.